MCP work in the background isn't waited for by a non-interactive Claude Code run (`claude -p`). What happens when the run ends depends on the kind of work. For an MCP task on a remote server, the job goes on, and following it again requires resuming that session, not as a one-shot `claude -p "<prompt>"` run. For an MCP call that automatic backgrounding moved, the call's result is lost.